People on a Pro, Max, Ultra, Team, or Enterprise plan can use that plan to sign in to the Claude Code extension for VS Code. They start on the chat panel's sign-in screen and complete the login in a browser. Of the options on that screen, the one for these plans is the button labeled **Claude.ai subscription**.